**Q: Zoom Windows Meeting SDK, bot should join muted. Which calls, what order?**

The advanced bot example in the partner-built Zoom plugin's Windows Meeting SDK guide (in Anthropic's knowledge-work-plugins repository) uses four steps. It gets the `IMeetingAudioController` from `meetingService`, the meeting service object, registers an audio event listener with `SetEvent()`, joins audio with `JoinVoip()`, and then calls `MuteAudio(0, true)`:

```cpp
IMeetingAudioController* audioCtrl = meetingService->GetMeetingAudioController();
audioCtrl->SetEvent(new AudioEventListener());
audioCtrl->JoinVoip();
audioCtrl->MuteAudio(0, true);
```

`AudioEventListener` stands for your own listener class, the object whose methods the SDK calls when audio events occur. The first argument to `MuteAudio` is a user ID, and the guide notes that 0 often means "self", so the last line mutes the bot.